Two teammates at an e-learning publisher load the same add-on's scan result into a shared table, and it lands under two labels: `credential-exposure` from one laptop and `credential_exposure` from the other. Both call the Plugins API of their Claude Enterprise organization and read `content_scan.reason`, the reason field in a plugin's content scan result.

The difference comes from a beta header. A request that sends `anthropic-beta: ce-plugins-2026-09-01` receives these values with hyphens in place of underscores. Some releases of the SDK and the `ant` CLI add that header on their own, so one teammate may be sending it without having written it. Upgrading to a release that does not send it changes the values returned.

Normalizing before storing makes the table independent of the installed release, as in this Python line for a non-null reason:

```python
reason = reason.replace("-", "_")
```